**Q: Can I set `depth` to 0 on `read_page` to get just the top of the tree? I assumed leaving it out means unlimited depth.**

Neither assumption holds. In the browser toolset of the Claude Platform's beta Messages API, the `depth` parameter of `read_page` sets the maximum depth of the accessibility tree that the tool returns. It is an optional number (null is also allowed) with a minimum of 1, so 0 is below the permitted range. Omitting it gives the default of 15 rather than an unlimited tree. The shallowest allowed read looks like this:

```json
{"depth": 1}
```

A smaller `depth` is also one of the two ways, along with `ref`, to narrow a read that exceeds the 50,000-character output cap.